Keeping a triage, the cease-and-desist that may follow it and any later response in a single workspace is the goal behind one rule for private practices. Since this kind of triage frequently moves on to drafting a cease-and-desist or routing a takedown, a private practice with no active matter should have one opened. The rule is stated in infringement-triage, Anthropic's skill in the ip-legal plugin of the claude-for-legal GitHub repository.